**`user.custom_tool_result` and `user.tool_confirmation`: the two answer events**

These two events are how a client replies to tool calls that arrive on the open event stream of a Claude Managed Agents (beta) session with async tools.

- `user.custom_tool_result` follows an allowed `agent.custom_tool_use` call and is sent once the client's tool has completed.
- `user.tool_confirmation` carries the client's decision on an `agent.tool_use`, `agent.mcp_tool_use` or `agent.custom_tool_use` call whose `evaluated_permission` is `ask`.

In both cases the client goes on reading the stream while the tool runs or the review takes place.